**Q: I've used plenty of integrations, so I assume the Uber plugin completes the whole ride booking inside Claude once I pick a fare. True?**

No, the booking is finished in Uber's own app. The Uber plugin for Claude lets you jump directly into booking your trip in the Uber app, and its marketplace listing states that "all ride requests are handed off to the official Uber app to be completed securely". The word "all" matters, since it applies to every ride request made through the plugin. In practice the work is split in two: you look at fare estimates and ride options with the plugin in Claude, and then the official Uber app takes over to complete the request.